For a file in a claude.ai chat, the Microsoft Purview sensitivity label it had at upload (such as Confidential) can be read in two direct ways through the Compliance API: by requesting the file's metadata, or by inspecting the `files` entries in the chat's messages. Those endpoints are Get file metadata and Get chat messages. Upload events are a third route. The Activity Feed can include labels on `claude_project_document_uploaded`, `claude_project_file_uploaded`, and `claude_file_uploaded` activities. Labels are a beta feature for Claude Enterprise organizations, though not every organization receives them.